Prompt caching, when paired with Resumable Messages (beta) on Claude Models on Google Cloud (Google managed), calls for one of two practices. The first is about order: in each request body, put `messages` ahead of `resumption` and ahead of every other top-level field whose value changes during the turn. The second is for applications written with the Python, Go, Java, or PHP SDK, which skip the ordering and send an unchanged `max_tokens` from the first request of the turn to the last.